**`sendCommand(userPtr, msg.c_str())` and stale user pointers**

`sendCommand(userPtr, msg.c_str())` is the targeted form of sending on the Zoom Video SDK command channel for Linux, addressed to one user by pointer. The Zoom plugin's troubleshooting notes call it risky: if that user has disconnected, the pointer may be stale and the send can fail. Their recommended fix is to broadcast by passing `nullptr`, which they describe as more reliable.

```cpp
// More reliable — broadcast to all
cmdChannel->sendCommand(nullptr, msg.c_str());

// Risky — user pointer may be stale
cmdChannel->sendCommand(userPtr, msg.c_str());
```